**Q: I assumed `execution_identity` on my Amazon Bedrock Managed Agents session was just the sandbox's execution role echoed back. Is it, and can I swap it mid-session?**

Neither is the case. `execution_identity` is the IAM role that the session itself runs as. It is not the execution role of the sandbox that `environment_id` names. The role is set when the session is created through the beta Create Session call, and it does not change afterward. The field is an object with this form:

```json
"execution_identity": {
  "type": "aws_role",
  "role_arn": "arn:aws:iam::111122223333:role/ExampleRole"
}
```

In requests, the top-level `role_arn` parameter is the older name for `execution_identity`, and a request that sends both fields fails with a 400 error.